Request settings need a review before a refused request from Claude Message Batches (stop reason `refusal`) is resent to another model. They have to fit the second model, so check them when building the retry instead of assuming that the originals carry over. Thinking blocks do not need removing: any that are in the conversation history can remain there for the retry.